Deploying a Model Context Protocol (MCP) server on serverless or edge infrastructure became possible once the protocol switched to request/response in place of its earlier bidirectional stateful design. Anthropic's view is that this makes MCP servers for Claude simpler to build, and simpler to scale as more people adopt them. The change is known as the stateless core and shipped in the July 28, 2026 spec release, MCP 2026-07-28.